**Stated posture and actual posture**

What lawyers believe their IP posture to be and what it really is come from two different places. Interview answers reveal the belief, while practice documents such as an enforcement playbook or a cease-and-desist template reveal the actual position, and each counts when a practice profile is written. On that reasoning, skipping the documents is listed as a failure mode for Claude to avoid in the cold-start-interview skill, which sets up the ip-legal plugin in Anthropic's claude-for-legal repository.